**Reference entry: `CORS requests are not allowed for this Organization`**

| Field | Value |
| --- | --- |
| API | Claude API |
| HTTP status | 401 |
| Error type | `authentication_error` |
| Message begins | `CORS requests are not allowed for this Organization` |

**Meaning.** An organization or workspace setting has blocked a browser request. The status and type suggest a bad key, but the credential is valid, so creating a new key addresses the wrong problem.

**How browser requests normally get through.** When code in a browser calls the Claude API directly, the call is cross-origin (CORS). The API admits it only if it includes `anthropic-dangerous-direct-browser-access: true`. Users of the TypeScript SDK get that header by setting `dangerouslyAllowBrowser` to `true`. The cost is that anyone using the page can read the key in its code.

**Why the header isn't enough here.** Some settings refuse browser requests even when the header is sent. Legacy zero data retention (Legacy ZDR) and HIPAA readiness are among them. The Claude Console offers no setting that overrides this block.

**Which requests are affected.** Only those that include an `Origin` header. Browsers add one, and server-side HTTP clients normally don't.

**What to do.** Move the call out of the browser. Have the page call your own back end, keep the credential there, and let the back end create a new request to the Claude API.